Organizations that pass one of Anthropic's verification programs gain access to a model that unverified organizations cannot use: Claude Mythos 5.2. A developer comparing it with Claude Fable 5.2 on Claude Platform will find identical specification and price figures, because underneath it is the same model as Fable 5.2. Verification is the condition attached to the Mythos name, and Anthropic describes the offering as Claude Fable 5.2 for verified organizations.